`client.beta.organization.users.update()` changes the organization role of a member of a Claude Console organization, and `client.beta.organization.users.remove()` offboards a member. Both are Admin API methods in the Anthropic Python SDK (`anthropic>=1.1.0`). Removal has one exception: admins can't be removed through the API. This example finds a member by email and promotes them:

```python
teammate = next(iter(client.beta.organization.users.list(email="new.teammate@example.com")), None)
if teammate is not None:
    teammate = client.beta.organization.users.update(teammate.id, role="developer")
    print(f"{teammate.email} is now {teammate.role}")
```